Claude usage bundles are pre-purchased amounts of usage credits, sold at a discount of up to 30% compared to standard usage credit rates. Usage credits cover Claude use that goes beyond a plan's included limits. The discount grows with the bundle, so a larger bundle saves a bigger share of its value than a smaller one. Bundles are offered on the Pro, Max, Ultra, and Team plans.